**My `ant` CLI keeps signing in to the same Claude Console organization and workspace every time I rerun `ant auth login`. How do I get into a different one?**

That's the profile at work. Each sign-in is stored under a profile, and the profile remembers its organization and workspace and reuses them on later sign-ins. You have two ways to move.

The first is to sign in under a new profile. You don't need to create it beforehand, because the sign-in creates a profile that doesn't exist yet:

```bash
ant auth login --profile work
```

As this is the first sign-in for `work`, you select its workspace in the browser, preceded by the organization if you belong to more than one.

The second is to change the existing profile's organization or workspace, then sign in again.